**Which search locale or fetch cap does a subagent use?**

If a subagent defines its own search location or its own limit on fetched content, its thread uses that value, with no blending of values from other agents. If it defines none, the thread takes the value of the calling agent, and failing that, whatever the session's agent is currently configured with. Claude Managed Agents (beta) applies this fallback in multiagent sessions to two settings: `max_content_tokens` on the `web_fetch` tool and `user_location` on the `web_search` tool.